Copying chats and projects from Claude for Government Web into Claude Desktop involves a browser approval followed by a download and a review. After the user picks Sign in to Claude for Government Web and then Sign in, they type Claude's one-time code into the browser tab and approve it. Returning to the app, they verify the displayed email, choose Fetch export, choose Continue, look over what will be added, choose Import, and close the results dialog with Done. The whole sequence starts from the Import button in Settings, under Import and export.